**Comparison: the two uses of `headersHelper` in Claude Code 2.1.238**

Claude Code 2.1.238 touched `headersHelper` in two places: it introduced the field for plugin marketplaces and tightened the rules for MCP servers that use it.

| | Plugin marketplaces | MCP servers |
|---|---|---|
| Kind of change | New feature | New restrictions |
| Where it is set | A url marketplace or a catalog entry | A project `.mcp.json`, plugin or agent file, or user, managed or claude.ai scope |
| Gate before running | A catalog entry's helper runs only on install or update of that plugin, after its command is shown | In a project `.mcp.json`, the folder's trust dialog must have been accepted |
| How the gate applies on the command line | `claude plugin install/update` ask `[y/N]`, or accept `-y` | The trust requirement also holds under `claude -p` |

For marketplaces, the helper is a command that mints HTTP headers, such as a short-lived token, for catalog fetches and same-origin archive fetches.

On the MCP side, the trust requirement also covers inline MCP servers in project or `--add-dir` agent files. A helper that comes from a project `.mcp.json`, a plugin or an agent file runs without inherited credential environment variables. Helpers at user, managed and claude.ai scope run from the Claude config directory.

Two nearby changes affect what these commands display. Since 2.1.238, `claude mcp list` and `claude mcp get` mark a disabled server as `⊘ Disabled` and skip connecting to it for a health check. In cloud sessions from 2.1.239, a plugin synced from claude.ai appears as `name@synced`, is toggled with `claude plugin enable/disable <name>@synced`, and never overrides a plugin of the same name that the user installed.